**Q: I believe the SMPs in a `k12-lesson-plan-creation` math lesson are chosen without a Knowledge Graph lookup. True?**

True. SMPs are the standards for mathematical practice, and the skill in the GitHub repository anthropics/k12-teacher-skills has Claude choose 2–3 of them from training knowledge. It states that no Learning Commons Knowledge Graph call is needed for this step. A tool named `list_standards_for_mathematical_practice` does appear among the Knowledge Graph tools that the skill lists as available for mathematics, but the SMP step, which is the sixth in the math sequence, doesn't call for it.